Trying to take a user out of a Claude Enterprise group they don't belong to produces a 404. Trying the same on a group whose `source_type` is `scim` produces a 400, because the identity provider controls that group's membership and the change belongs there. Code should handle both statuses when it calls the Admin API's remove-member endpoint, `DELETE /v1/organizations/rbac_groups/{rbac_group_id}/members/{user_id}`.